# Translation exercise: an Amazon Bedrock bearer-token client from TypeScript to C# and Go

A bearer token lets an Anthropic SDK call Claude on Amazon Bedrock without AWS credentials. Each SDK accepts it under a different name, and the standard examples set a region next to it. All code here targets Claude Opus 4.6 on `bedrock-runtime`. Models numbered 4.6 or lower don't support API version `2026-10-21` on Bedrock, so use the last major SDK version before it (for TypeScript, `npm install @anthropic-ai/bedrock-sdk@0`).

**Given (TypeScript):**

```typescript
import AnthropicBedrock from "@anthropic-ai/bedrock-sdk";

const client = new AnthropicBedrock({ apiKey: "your-bearer-token", awsRegion: "us-west-2" });
const message = await client.messages.create({
  model: "us.anthropic.claude-opus-4-6-v1",
  max_tokens: 1024,
  messages: [{ role: "user", content: "Hello!" }]
});
```

**Task.** Build the equivalent client in C# and in Go.

**C# solution.** The token moves out of the client's options and into a credentials object, where it is called `BearerToken`.

```csharp
var client = new AnthropicBedrockClient(
    new AnthropicBedrockApiTokenCredentials
    {
        BearerToken = "your-bearer-token",
        Region = "us-west-2",
    }
);
var response = await client.Messages.Create(new MessageCreateParams
{
    Model = "us.anthropic.claude-opus-4-6-v1",
    MaxTokens = 1024,
    Messages = [new() { Role = Role.User, Content = "Hello!" }],
});
```

**Go solution.** Go wants a provider rather than a bare string. `NewStaticBearerTokenProvider` lives in `github.com/anthropics/anthropic-sdk-go/bedrock`, while the `aws.Config` type that holds it, together with `Region`, is imported from `github.com/aws/aws-sdk-go-v2/aws`.

```go
cfg := aws.Config{
	Region:                  "us-west-2",
	BearerAuthTokenProvider: bedrock.NewStaticBearerTokenProvider("your-bearer-token"),
}
client := anthropic.NewClient(bedrock.WithConfig(cfg))
```

**Marking guide.** A correct answer maps TypeScript's `apiKey` to `BearerToken` on C#'s `AnthropicBedrockApiTokenCredentials` and to `BearerAuthTokenProvider` on Go's `aws.Config`. The Python counterpart, for extra credit, is `api_key` on `AnthropicBedrock`.